A university librarian is preparing a workshop on reading search results. His screenshots show a paragraph written by an AI, short excerpts under regular results, source citations, plain links and suggested next questions. Students lump them together as "what the search said," and he wants them sorted by kind.

Sorting of this type is the job of `ai-search-surface-inventory`, one of the skills in the AI Search & SERP plugin that Automations.app lists on the Claude marketplace. The skill classifies AI search and answer surfaces, the places where such results appear. It distinguishes five things: generated answers, ordinary snippets, cited sources, linked references and conversational follow-ups. Cited sources and linked references are separate categories in that list, as are generated answers and ordinary snippets, which gives the librarian the distinctions his students were missing.